An on-call engineer for a live-chat shopping assistant wants a warning before `speed: "fast"` requests to Claude Opus 5.5 start getting throttled. At present, the first sign of trouble is a `429` error.

These requests use fast mode, which has its own rate limit, and responses report its status in six headers:

| Header | Meaning |
| --- | --- |
| `anthropic-fast-input-tokens-limit` | Maximum fast mode input tokens per minute |
| `anthropic-fast-input-tokens-remaining` | Fast mode input tokens left |
| `anthropic-fast-input-tokens-reset` | When the input token limit resets |
| `anthropic-fast-output-tokens-limit` | Maximum fast mode output tokens per minute |
| `anthropic-fast-output-tokens-remaining` | Fast mode output tokens left |
| `anthropic-fast-output-tokens-reset` | When the output token limit resets |

The engineer can log the two `-remaining` values and alert when either runs low against its `-limit`. The organization's fast mode rate limits also appear on the Rate limits page in the Claude Console. On Claude Models on Google Cloud (Google managed), Google Cloud manages rate limits and quotas.